**Q: In the TypeScript Agent SDK, does `priority: 'now'` always interrupt the turn?**

No. On Claude Code v2.1.286 or later, an `SDKUserMessage` that combines `priority: 'now'`, a `uuid` field and `origin: { kind: "human" }` causes work that can continue to be moved to the background, and Claude reads your message in the same turn. Shell commands, subagents and MCP tool calls count as such work, and from v2.1.287 WebFetch and WebSearch calls do too. Otherwise, Claude Code interrupts the turn and your message is what Claude reads next.

Leave off the human origin and you get the interrupt: `'now'` without `origin: { kind: "human" }` stops the turn, and Claude then reads the message.